Which columns belong in a table of claude.ai chats? A developer building a reporting dashboard for a restaurant franchise needs the answer before writing the migration.

The Compliance API List chats response, available to Claude Enterprise organizations, defines the shape. Its top level holds `data` plus the pagination fields `has_more`, `first_id` and `last_id`. Every entry in `data` carries an `id` of the form `claude_chat_...`, along with `name`, `created_at`, `updated_at`, `deleted_at`, `href`, `model`, `organization_uuid` and `project_id`. Two fields are nested objects:

```json
{
  "user": {
    "id": "user_01WxYzAbCdEfGhJkMnPqRsTu",
    "email_address": "user@example.com"
  },
  "tags": {
    "cost_code": "CC-4410"
  }
}
```

No column for message text can be filled from this call, because the list carries metadata only. Content comes from Get chat messages, requested per chat ID.